Because the kickoff of a scheduled agent is stored in its deployment (beta) at setup, a Claude Managed Agents app has nothing to send per run and writes no session loop. What it still needs is a way to collect output, a way to answer paused tool calls, and a way to test. Output is reached from the newest `deployment_runs` entry, whose `session_id` leads to the Console URL and to `files.list(scope_id=session_id)`. Testing before the first scheduled firing, which also serves as the smoke test, is done with `POST /v1/deployments/{id}/run`.